Every API call to the Zoom Video SDK on Linux has to come from the GLib main thread, according to the troubleshooting guide in the Zoom plugin for Claude. Code running on a background thread, a `std::thread` included, cannot call SDK methods directly. When it tries, the call fails with error code 2, which the SDK names `ZoomVideoSDKErrors_Internal_Error`.